`mcp` and `mcpsdk` are the two package names that appear when a Go program feeds an MCP server's tools to the Claude API's beta tool runner. `mcp` is Anthropic's package, fetched first with `go get github.com/anthropics/anthropic-sdk-go/v2/mcp`, and it turns MCP tools into runner tools. `mcpsdk` is an alias for the Model Context Protocol Go SDK package, used to create the client and open the session.

```go
import (
    "github.com/anthropics/anthropic-sdk-go/v2/mcp"
    mcpsdk "github.com/modelcontextprotocol/go-sdk/mcp"
)
```